**Using `updated_since` for MCP Registry syncs**

`updated_since`, a query parameter on the MCP Registry's `GET /v0.1/servers` endpoint (in preview), is what an aggregator (a downstream service that keeps its own copy of registry data) should use for each sync after the initial paginated download. It spares the aggregator from downloading the entire registry again. During one sync, the timestamp stays the same while the aggregator follows every `nextCursor`, the response value that leads to the next page. A new checkpoint is saved only after all pages have been applied successfully.